**Checks to run before committing to claude-cookbooks?**

The Claude Cookbooks contributing guide lists three quality checks: lint with ruff and apply fixes, format with ruff, and run the notebook validation script.

```bash
uv run ruff check skills/ --fix
uv run ruff format skills/

uv run python scripts/validate_notebooks.py
```

Executing a notebook end to end is a separate, optional step, and it requires an API key. It uses nbconvert, the tool the repository relies on for notebook execution:

```bash
uv run jupyter nbconvert --to notebook \
  --execute skills/classification/guide.ipynb \
  --ExecutePreprocessor.kernel_name=python3 \
  --output test_output.ipynb
```

Swap `skills/classification/guide.ipynb` for the path of the notebook you changed.